**Decision Guide: Should This Claude API Feature Be a Workflow or an Agent?**

A workflow is a fixed series of calls to Claude that you define in advance. An agent gives Claude basic tools and leaves the plan to Claude. Work through these questions before you build.

**1. Start from the default.** The general recommendation is to implement a workflow wherever possible and to resort to an agent only when one is truly required. Your primary goal as an engineer is to solve the problem reliably. Users want a product that works consistently, and they probably don't care whether a fancy agent sits behind it.

**2. Is the process well defined?** If so, build a workflow. Its execution is more predictable and reliable than an agent's, it is better suited to specific, well-defined problems, and it supplies the dependability that most production applications need.

**3. Can you name the exact inputs?** A workflow requires that you know them. It is dedicated to specific types of tasks, so it is far less flexible than an agent and generally gives users a more constrained experience. Confirm that your product can accept those limits.

**4. Are the requirements impossible to fix in advance?** Unpredictable, varied user requests that call for creative problem-solving are the case for an agent.

**5. Will the system meet situations you can't anticipate?** An agent can handle novel situations that nobody foresaw during development, and it can ask the user for additional input when needed.

"Yes" to questions 2 and 3 indicates a workflow. "Yes" to questions 4 and 5 indicates an agent.